**Q: How do I see what a given RBAC role is actually allowed to do in my Claude organization? Is there an API for that?**

Yes. Call the Claude API's List RBAC Role Permissions endpoint, which is part of the beta API. RBAC stands for role-based access control, and this endpoint returns the permissions that one RBAC Role grants:

```
GET /v1/organizations/rbac_roles/{rbac_role_id}/permissions
```

Put the role's ID into the URL as the `rbac_role_id` path parameter. Check your organization type before building on it, because only Claude Enterprise organizations can use the RBAC Roles API. If you are not on Claude Enterprise, this endpoint is not available to you.